Removing content from a skill in Claude Desktop on third-party (3P) does not always clear it from the device. From version 20.10192.0 on, the app keeps as many as 20 previous versions per skill, which may still contain the removed material. Those versions are stored with the skills that the user created or uploaded, in `local-agent-mode-sessions/skills-plugin/` under the application-data directory.